An async tool call may still be in progress at the point where a Claude Messages API conversation gets summarized. For that reason, deleting the messages ahead of the summary yourself is risky in applications with async tools. The approach that is safe in every case is to send the original messages and leave removal to the API. This applies to the `compaction` block produced by threshold compaction, the beta feature enabled with `compact-2026-01-12` and a `compact_20260112` edit.